# Worked example: how long past Claude deprecation windows lasted

An engineering manager wants to know how much time to reserve for a model migration. The deprecation window is the span between the day Anthropic announces a model's retirement and the day the model is retired and requests begin to fail. For publicly released models, Anthropic gives at least 60 days' notice. The manager counts the days for five past announcements.

| Model ID | Deprecated | Retired | Days | Recommended replacement |
| --- | --- | --- | --- | --- |
| `claude-2.0`, `claude-2.1` | January 21, 2025 | July 21, 2025 | 181 | `claude-opus-4-8` |
| `claude-3-sonnet-20240229` | January 21, 2025 | July 21, 2025 | 181 | `claude-sonnet-5-5` |
| `claude-3-opus-20240229` | June 30, 2025 | January 5, 2026 | 189 | `claude-opus-4-8` |
| `claude-3-5-haiku-20241022` | December 19, 2025 | February 19, 2026 | 62 | `claude-haiku-4-5-20251001` |
| `claude-3-haiku-20240307` | February 19, 2026 | April 20, 2026 | 60 | `claude-haiku-4-5-20251001` |
| `claude-opus-4-1-20250805` | June 5, 2026 | August 5, 2026 | 61 | `claude-opus-4-8` |

Claude 2, Claude 2.1, Claude Sonnet 3 and Claude Opus 3 each had roughly six months. The three later retirements on the Claude API ran close to the minimum: 62 days for Claude Haiku 3.5, exactly 60 for Claude Haiku 3 and 61 for Claude Opus 4.1.

The manager therefore plans for testing and rollout to fit within 60 days. These dates apply to Anthropic-operated platforms. Partner-operated platforms, namely Amazon Bedrock and Claude Models on Google Cloud (Google managed), set their own schedules.